**One error that looks the same on both endpoints**

Most linked billing refusals change shape with the endpoint: `/v1/messages` has one error form and the `request-id` header, while `/v1/chat/completions` has its own form and `x-request-id`. A single case in this Claude Platform OAuth beta feature ignores the split. Whichever endpoint you called, it comes back in the `/v1/messages` form, with its ID under `request-id`, so a `/v1/chat/completions` client has to read that form and header too. The case is the `401` returned for an access token.